The Claude Academy course "Claude with Google Cloud's Vertex AI" contains 9 quizzes. Eight of them close the eight topic modules, one quiz per module, starting with the quiz on accessing Claude with the API and ending with the quiz on agents and workflows. The ninth is the Final assessment quiz. After it, the course outline lists a completion badge.